Leila's prototype asks Claude in one request to turn a photo of a metal hinge into a 3D model. She has no check on whether the result resembles the photo.

An image-to-CAD workflow built with the Claude API splits the job into four predetermined steps:

1. Feed the image into Claude and ask it to describe the object.
2. Based on that description, ask Claude to model the object using the CadQuery library.
3. Create a rendering.
4. Ask Claude to grade the rendering against the original image.

When the grading step finds issues, the workflow loops back to the modeling step to fix them; otherwise it is done. A workflow, a series of calls to Claude in a predefined order, suits Leila because she knows what should happen to each image. The fourth step supplies her missing check.